An estimator at a job shop has tracked how long finished jobs really took in her own workbook for years. She doubts that a homemade sheet is good enough to feed a data merge.

It is. The data-consolidate skill in Anthropic's Claude for Manufacturing plugin calls this input operation actuals: setup and run hours per closed production work order and operation. They come from NetSuite closed work orders where licensed, or from Infor M3 work order operations. Otherwise they come from an export or an Excel sheet, in CSV or XLSX form.

The skill states that routings and actuals are often a spreadsheet someone keeps, and that this is a complete input. One condition applies to her file: the skill recognizes actuals by header, and a file that misses a signature column is named as unrecognized, not loaded with the gap filled.